# Runbook: handling thinking blocks when your service owns Claude Fable 5.2 history

This runbook is for services that assemble the Messages API `messages` array themselves. Claude Fable 5.2 runs a prefix check on each request, which fails if `system`, `tools`, or earlier messages were edited and thinking blocks are then sent back.

**Standing rules**

- Echo each `thinking` block unmodified on every turn, even when it is empty.
- Replay a stored conversation through the account that created it or a linked account. The API drops Claude Fable 5.2 thinking blocks that came from another account.
- Expect a router or fallback that hands a conversation to Claude Fable 5.1 to lose Claude Fable 5.2's blocks. Claude Fable 5.1 proceeds without them.

**Before cutover**

Run a realistic session with these two settings:

```text
anthropic-beta: thinking-binding-controls-2026-08-01
thinking.block_binding.prefix_mismatch_behavior = "drop_block"
```

The first line is the beta header, and the second is the request setting that depends on it. Write `input_transformations` to your logs and correct the cause of every `prefix_binding_mismatch` entry. If you use the MCP connector without pinning a server's tool list, run the session against `claude-fable-5-2` in addition to your current model.

**In production**

Choose one value for `prefix_mismatch_behavior`:

1. `"error"`, the default, suits services where a mismatch can only be a bug. Alert on the 400 errors. Resending the same body doesn't clear them.
2. `"drop_block"` keeps requests going without the affected reasoning while edits are being fixed. Monitor `input_transformations`, and plan to stop using it, because dropping blocks can drive output tokens up.